How a workflow run ended is recorded in the `type` of its `result` (`Type` and `Result` in C# and Go). In the Claude Managed Agents beta, that `result` travels in `workflow_run.status_ended`, the event marking the end of the run, along with the `workflow_run_id` that ties it to the run. Code listening to the stream of a session whose agent uses dynamic workflows reads this event to learn both that a run is over and in what way it finished.